**Deferring MCP tools only when they take up enough context**

Claude Code can decide by size whether to defer MCP tool definitions. Below 10% of the context window they load upfront; at or above that mark they move behind tool search and load on demand. The switch can be sticky, so tools may remain deferred after their combined size shrinks under the line again. This threshold mode is selected with `ENABLE_TOOL_SEARCH=auto`, and appending a number between 0 and 100 changes the cutoff, as with 5% here:

```bash
ENABLE_TOOL_SEARCH=auto:5 claude
```